The three-way comparison framework in the variance-analysis skill of Anthropic's finance plugin (knowledge-work-plugins repository) is a table with one row per metric, such as Revenue, COGS and Gross Profit. Each row shows the Budget, Forecast and Actual amounts. Four more columns follow: Bud Var ($) and Bud Var (%) for the budget variance, and Fcast Var ($) and Fcast Var (%) for the forecast variance, so both variances appear in dollars and in percent.